An IT administrator at an engineering firm finds that developers' laptops are full of old remote coding sessions, some opened over SSH on build servers and some in WSL. She wants the app to clear them out without a manual sweep.

Her company runs a third-party (3P) deployment of Claude Desktop, so the setting that fits is `codeSessionRetentionIncludeSshAndWsl`. Claude Desktop v18.19841.1 (2026-12-01) added it, and it is off by default. When she turns it on, the app deletes idle SSH and WSL sessions from the computer 7 days past the `codeSessionRetentionDays` period, or usually 37 days if work waits or may still run.

She should warn developers first, for two reasons. A deletion has no undo, and the setting can end Claude Code on SSH hosts.